For each new task in Claude Cowork, one setup decision matters more than any other: which folder Claude is pointed at. That choice determines both what Claude reads and where its results land. Every file inside gets read, whether it is a PDF, a PowerPoint deck, an Excel file, a Word doc or another type, and the completed work appears in the same place. A user makes the choice in the Claude desktop app by adding a folder on their computer from the message box, and it becomes the working folder.